`claude-sonnet-5-6`, `claude-sonnet-5-5` and `claude-sonnet-5` are Sonnet values for the `model` body parameter of the Claude Messages API, and each is described as an efficient model for coding and agents. The Sonnet value `claude-sonnet-4-6` is accepted as well, with a different description: the best combination of speed and intelligence.

```json
{
  "model": "claude-sonnet-5-6",
  "max_tokens": 1024,
  "messages": [{"role": "user", "content": "Hello, Claude"}]
}
```